The real MCP server for a wedding-planning app is weeks from finished, but the infrastructure engineer wants to check the connection to Claude today. A throwaway server is enough for that.

The Docker Compose install of MCP tunnels on Claude Platform (research preview) has an optional Python sample, `hello_server.py`, which serves a `hello` tool on port 9000. With that file in `mcp-tunnel/`, append this entry under `services` in `docker-compose.yaml`:

```yaml
  hello-mcp:
    image: python:3.13-slim
    working_dir: /app
    volumes:
      - ./hello_server.py:/app/hello_server.py:ro
    command: sh -c "pip install --quiet mcp && python hello_server.py"
    restart: unless-stopped
```

The container installs the `mcp` package and then launches the read-only mounted script. In `config/mcp-proxy.yaml`, the route `echo: http://hello-mcp:9000` targets this service, and the routed URL is `https://echo.<your-tunnel-domain>/mcp`. The same entry works with or without programmatic access.